**Cost analysis in `/vendor-review`**

The `/vendor-review` skill in Anthropic's Operations plugin (GitHub repository anthropics/knowledge-work-plugins) bases its cost analysis on total cost of ownership, described in its evaluation framework as "not just license fees". Besides the license, the analysis counts implementation and migration costs, training and onboarding costs, and ongoing support and maintenance. It also counts exit costs, with data migration and contract termination given as the examples.